**Q: I assume the held-away tool in Zocks Advisor Intelligence is only for tracking down clients' old 401(k)s. Correct?**

Its scope is wider than that. The `held-away-radar` skill in the Zocks Advisor Intelligence plugin for Claude produces a ranked pipeline of held-away asset opportunities, and old 401(k)s are only one kind. The plugin's listing also names outside brokerage accounts, inheritances, business sale proceeds, real estate and spouse assets. The opportunities come from the advisor's own recent meetings. Because the skill is built exclusively on Zocks' structured meeting intelligence, it requires the Zocks MCP connection and refuses to run without it. No other connector or uploaded transcript can replace that connection.